**Q: Set updatedToolOutput to the string "[redacted]" for a Bash call in Claude Code. Claude got the real output anyway. Why?**

The value a `PostToolUse` hook returns in `updatedToolOutput` must match the tool's output shape. When it doesn't match a built-in tool's shape, Claude can get what the tool returned instead of your replacement. Built-in tools return structured objects rather than plain strings, and `Bash` returns one with four fields:

```json
{"stdout": "[redacted]", "stderr": "", "interrupted": false, "isImage": false}
```

MCP tools follow a different rule. For those, return either a string or an array of content blocks:

```json
[{"type": "text", "text": "[redacted]"}]
```

A bare string is therefore acceptable for an MCP tool but is the wrong shape for `Bash`.